A study coordinator wants new staff to see at a glance when a surprising event goes to which committee and whose signature belongs on the paperwork. He wonders whether all of that has to fit inside the protocol itself.

The NIH/FDA protocol template in Anthropic's clinical-trial-protocol skill (anthropics/healthcare repository) splits the work. Section 8.4.2 of the protocol describes the procedures and timeframes for reporting unanticipated problems (UPs), while further details should be included in a MOP or SOP.

That document should hold a description and a flow chart of when events are reported to oversight groups and to regulatory groups. The template's examples of oversight groups are a DSMB, a safety monitoring committee and an independent safety monitor. The MOP or SOP should also say which study staff are responsible for completing and signing off on the UP report forms.